When a design needs changes, the user can either adjust a single element by hand or have Claude rework the entire piece. Both routes are open in a Claude plugin whose listing says "No design skills needed" and claims that each layer remains under the user's control, as in Figma or Canva. The plugin described this way is Moda - Slides and Designs.